**How to debug authentication failures in the Zoom Meeting SDK for Web**

A join through the Zoom Meeting SDK for Web can fail on the app's SDK Key (also called the Client ID), on the JWT signature, on a user token or on permissions. The steps below follow the error-code reference in the Zoom plugin, a Claude plugin for Zoom integrations in Anthropic's knowledge-work-plugins repository.

1. **Check the SDK Key.** If the error is `3704` API_KEY_INVALID, the SDK Key/Client ID is not valid, so verify the SDK credentials in Marketplace. If it is `3710` API_KEY_DISABLED, the key has been deactivated; re-enable it in Marketplace or create a new app.

2. **Check the signature.** Three codes concern it. For `3705` SIGNATURE_EXPIRED, the JWT signature has expired, and you generate a new one with a valid `exp`. For `3708` ROLE_ERROR, the role in the signature is incorrect; use role 0 for a participant or role 1 for a host. For `3712` SIGNATURE_INVALID, verification failed, so check the SDK secret and verify how the signature is generated.

3. **Check the token.** ZAK and OBF tokens are the values passed in the `zak` and `obfToken` join parameters. `3265` TOKEN_ERROR means that token validation failed, and `3623` TOKEN_ERROR_ALT is an alternate code handled the same way. In both cases, inspect the ZAK/OBF token's format and expiry.

4. **Check permissions.** `3713` NO_PERMISSION reports insufficient permissions. Verify the account permissions and the scopes.

Expiry appears at two of these steps. An expired signature produces `3705`, whereas the expiry check for `3265` and `3623` applies to the ZAK/OBF token.